On closing day, Yusuf's store connection returns his orders but fails when it tries to read the money paid out to him. He sells bicycle parts on Shopify and asks whether the whole close is now stuck.

The month-end-prep skill in Anthropic's Small Business plugin covers the case where the payout read fails because the connector's scopes exclude Shopify Payments. The skill runs two Shopify reconciliations, orders to revenue and payouts to bank, and only the second is affected. The orders-to-revenue leg still runs.

The payout-to-bank leg has two possible outcomes. It can use a payout report that the owner exports from Shopify, or it is listed as not reconciled this month. The skill tells Claude to say which of the two happened. If Yusuf wants that leg completed, he exports the payout report from Shopify and provides it.